**Q: If I generated brand guidelines earlier in my session and also have a saved file, the session version wins in the Brand Voice plugin, right?**

Right. The brand-voice-enforcement skill in Tribe AI's Brand Voice plugin tells Claude to search in a fixed order and stop at the first hit:

1. Guidelines generated earlier in the session via `/brand-voice:generate-guidelines`
2. The local file `.claude/brand-voice-guidelines.md`
3. Asking the user

Session-generated guidelines rank first because the skill regards them as the freshest and as the best reflection of the user's most recent intent. They are already in the conversation, so the skill has Claude use them directly.